**What an MCP tunnel route exposes**

An MCP tunnel route in Claude Enterprise exposes each path on its internal host and port, both to Claude and to any process that can reach the proxy. A route such as `auth: https://sso.example.corp:8443` therefore opens everything served at that host and port, including paths unrelated to sign-in. For an OAuth authorization server route, point it, if you can, to an address that serves only the OAuth endpoints.